A researcher asks Claude Code to tidy her analysis scripts, and one ordinary step is stopped. The wording makes her think she asked for something risky:

```text
Auto mode could not evaluate this action and is blocking it for safety — run with --debug for details
```

Auto mode in Claude Code relies on a classifier model to decide whether an action is approved automatically. This short form of the message means the classifier returned an unparseable response, so there was no decision to act on. Retrying the action usually succeeds on the next attempt.

To see more, she can start Claude Code in debug mode and repeat the action, which puts details in the debug log:

```bash
claude --debug
```

A longer variant that mentions `a safety check separate from auto mode` has a different cause, and retrying doesn't help with that one.